The `log` feature of the Anthropic Rust SDK (the `anthropic` crate, public beta) is tracing's `log` feature, and its effect is not confined to this crate. Cargo unifies features, so it also affects your other dependencies. The same is true of two serde_json features, `preserve_order` and `float_roundtrip`. `log` is a default that can be dropped, but the crate always enables the two serde_json features.